The macOS Video SDK versioning and compatibility reference is a file in the partner-built Zoom plugin for Claude, kept in the anthropics/knowledge-work-plugins repository on GitHub. Under its package evidence heading it records which build of the Zoom Video SDK for macOS was examined. The package is `zoom-video-sdk-macos-2.5.0.zip`, and the version file inside that package reads `v2.5.0 (75746)`.